A third-grade teacher once handed out a fraction question whose denominators went beyond what the grade's target covers. Her students froze, and she could not tell what they actually understood. She wants her next check to stay in bounds.

The k12-check-for-understanding skill from anthropics/k12-teacher-skills builds 1–3 item formative math checks. When the Learning Commons Knowledge Graph connector is available, it has Claude retrieve the standard's learning components, its granular learning targets, with `find_learning_components_from_standard(caseIdentifierUUID)`. A component may carry constraints such as number ranges, denominator sets, operation types or representational forms. Under the skill, any such constraints bind item design. If the component for her fraction target carries a denominator set, the questions have to keep to that set.